**Our company has several Anthropic organizations. If I accept the EFS terms for one, are the rest untouched?**

Possibly not. Accepting the terms for Enterprise Frontier Safeguards (EFS, in beta) switches on the Compliance API, which begins recording activity. It does so for your organization and for every other eligible organization tied to your Verification Portal profile (portal.anthropic.com). One that you link to the profile afterward can receive the Compliance API as well.

The parent relationship works differently. When a Claude Console organization sits under a parent organization, the Compliance API reaches neither the parent nor its other organizations through that relationship. In a Claude Console organization that has EFS, you have no way to turn the Compliance API off yourself.